**Q: I work at a security vendor. Is there a way for our platform to be the thing that inspects Claude Enterprise traffic for our customers?**

There is. Inference hooks, Anthropic's inline data loss prevention feature for Claude Enterprise, is built on a webhook-based protocol with a documented schema, so security vendors can build an integration with it. Claude Enterprise customers can then point their organization at the vendor's platform. In this design, the server an organization points to receives the prompt and its surrounding context and returns a verdict of allow or deny, and the same check runs on tool responses. Anthropic addressed this invitation to vendors on August 5, 2026, when inference hooks launched in beta.